A spot reclaim, an out-of-memory kill, a node eviction, or an operator's own scale-down or rollout can remove the runner that holds a session in a Claude Code self-hosted environment (public beta for Team and Enterprise plans). Anthropic sees a runner that went silent, deregistered, or was deleted. When a spawn request follows for that cause, an orchestrator on Claude Code v2.1.318 or later passes the `spawn-runner` hook a `CLAUDE_RUNNER_SPAWN_REASON` of `runner_lost`, which signals that you should trace what stopped or disconnected the runner.